**Artifact permission prompts in the terminal and VS Code**

The artifact data-edit permission prompt in the Claude Code terminal was redesigned in version 2.1.268 (September 10, 2026). It became a card that showed the document count and who could open the artifact. In the same release, the VS Code extension changed some of its artifact permission prompts, though not all of them, to omit the "don't ask again" choice, matching the terminal.